**Q: Do I still need the plugins beta header in Go? And where did the method for setting a plugin's installation setting go?**

The header is no longer needed. Version 2.22.0 of the Anthropic Go SDK (2026-12-14) added support for plugins and plugin marketplaces outside beta. From that release, the beta plugins methods stopped sending the `ce-plugins-2026-09-01` beta header, because the API no longer needs it.

As for the missing method, it was renamed. The beta method that writes a plugin's installation setting changed from set to update, which is the name it has outside beta. The rename applied to the SDK libraries and to the matching CLI command, so update both Go callers and any scripts that use the beta command.